**Q: I remember the finance plugin's audit skill using one set of sample sizes for every per-transaction control. Is that so?**

It uses two sets, split at a population of 250. The audit-support skill in Anthropic's finance plugin recommends SOX samples of 20 for low risk, 30 for moderate risk and 40 for high risk when a per-transaction control has a small population, meaning under 250. For a large population of 250 or more, the numbers rise to 25, 40 and 60. Daily controls, whose expected population is about 250, share the smaller set of 20, 30 and 40. A high-risk per-transaction control with several thousand items would therefore call for 60 samples, while a high-risk daily control calls for 40.